May 6, May 19 and June 10 were the 2026 dates that Anthropic set for its developer conference. The earliest, May 6, 2026, belonged to San Francisco. London was to follow on May 19, 2026, and Tokyo was to come last on June 10, 2026. All three were editions of Code with Claude.